Base44, the Claude-powered app-building platform in the Claude Marketplace, can be applied to HR and people operations. According to its listing, structured workflows replace the email chains behind three processes: onboarding, performance reviews and time-off approvals. HR then runs the full process in one place, from request to completion.